# Low cache hits on a batch that repeats the same instructions

Thousands of Claude requests in one batch open with the same lengthy system message, yet prompt caching hits less often than hoped. Processing time is a factor to check, since batch processing can run past 5 minutes. For shared context like this in the Message Batches API, the option to consider for better hit rates is the 1-hour cache duration.